`page` and `next_page` work as a pair when reading a local session transcript (a session from a user's machine) through the Claude Compliance API, available to Claude Enterprise organizations. Each response supplies `next_page`; send it back as `page` on the following request, and stop only when it is `null`. The `limit` parameter is 100 by default and 1,000 at most. A response that hits its size limit ends the page early, so the message count can't tell you whether more remain.